# Pull request feedback: settings module for a Bedrock service

The Python constants below were proposed for a service that calls Claude Sonnet 5.6 on Amazon Bedrock (bedrock-runtime) and reads screenshots of bug reports.

```python
MODEL_ID = "claude-sonnet-5-6"
CONTEXT_TOKENS = 1_000_000
MAX_OUTPUT_TOKENS = 300_000
BETA_HEADER = "output-300k-2026-03-24"
BUDGET_TOKENS = 8_000
```

**`MODEL_ID`: change it.** Bedrock-runtime names this model `global.anthropic.claude-sonnet-5-6`. The short form is right for the Claude API, Microsoft Foundry, Claude Platform on AWS, and Claude Models on Google Cloud (Google managed or Anthropic managed).

**`CONTEXT_TOKENS`: approved.** Claude Sonnet 5.6 has a 1M-token context window. Screenshots are fine too, since the model takes text and images in and returns text.

**`MAX_OUTPUT_TOKENS` and `BETA_HEADER`: lower the first and remove the second.** Max output for Claude Sonnet 5.6 is 128K tokens, the synchronous Messages API limit. The `output-300k-2026-03-24` beta header raises output to as much as 300k tokens on the Message Batches API, for Claude Opus 5.5, Opus 5, Opus 4.8, Opus 4.7, Opus 4.6, Sonnet 5.5, Sonnet 5, Sonnet 4.6, and Haiku 5.5. Claude Sonnet 5.6 does not appear among those models.

**`BUDGET_TOKENS`: delete it.** `budget_tokens` is the control for extended thinking, the manual mode found on earlier models. Claude Sonnet 5.6 uses adaptive thinking, where the model decides how much to think, and that mode is always on. The effort parameter steers the depth, and its default on the Claude API is `medium`.

The corrected ID line:

```python
MODEL_ID = "global.anthropic.claude-sonnet-5-6"
```